`client.messages.create` in the Claude API's Python SDK takes adaptive thinking through the `thinking` argument and thinking depth through `output_config`. With adaptive thinking, the model determines when and how much to think. This request targets `claude-opus-5-6` (Claude Opus 5.6), uses `high` effort as an example level, and sends no `budget_tokens`:

```python
client = anthropic.Anthropic()

client.messages.create(
    model="claude-opus-5-6",
    max_tokens=16000,
    thinking={"type": "adaptive"},
    output_config={"effort": "high"},
    messages=[{"role": "user", "content": "..."}],
)
```